The example prompt for an interactive regression canvas on Claude.ai reads:

"I'm learning linear regression and I can do the formula but I don't get it. Can you give me something where I can mess with the data points myself and watch what happens to the line? I want to actually feel why one weird point can throw the whole thing off. Can you help me visualize?"

In response, Claude builds an empty scatter plot in the chat, where the user places points, drags them, and sees the fitted line react.